**`OTEL_RESOURCE_INCLUDE_HOST` in Claude Code**

`OTEL_RESOURCE_INCLUDE_HOST=1` adds the machine's name and ID to the resource attributes of Claude Code's OpenTelemetry data. It covers all three kinds of output: metrics, events and traces. The variable is disabled by default, and using it requires Claude Code v2.1.326 or later.

```bash
export OTEL_RESOURCE_INCLUDE_HOST=1
```